**New to TypeScript agents. How do I choose between stopping and carrying on when one of Claude's tools errors out?**

You make that choice inside the loop of the beta tool runner in Anthropic's TypeScript SDK. With `runner` created by `client.beta.messages.toolRunner({...})`:

```typescript
for await (const message of runner) {
  const toolResultMessage =
    message.stop_reason === "tool_use" ? await runner.generateToolResponse() : null;

  if (toolResultMessage && typeof toolResultMessage.content !== "string") {
    for (const block of toolResultMessage.content) {
      if (block.type === "tool_result" && block.is_error) {
        throw new Error(`Tool failed: ${JSON.stringify(block.content)}`);
      }
    }
  }
}
```

The results are requested only on a `tool_use` turn. The guard confirms that a result exists and that its content is not a plain string before you iterate over blocks. Throwing, as shown, ends the loop. To continue, replace the `throw` with `console.error`, and the error result goes on to Claude to handle.